The administrator of a company's identity system is about to retire an OAuth client, and first she needs to find out which stored credentials use it to renew their tokens. With the Anthropic Terraform provider (public beta), she can list a vault's credentials through the `anthropic_beta_vault_credentials` data source and read `items.auth.mcp_oauth.refresh`, the refresh token configuration of a credential that supports token refresh. It has five read-only attributes. `client_id` is the OAuth client ID used when refreshing the access token, which is the value she compares. `resource` is the OAuth resource indicator, and `scope` is the OAuth scope for the refresh request. `token_endpoint`, a String marked Sensitive, is the URL used to refresh the access token. The fifth, `token_endpoint_auth`, is a nested attribute.